Suppose an agent works for 30 minutes and then waits two hours for a reply in the `idle` status. Only the 30 minutes in `running` are charged, which comes to $0.04 USD at $0.08 per session-hour, measured to the millisecond. Periods in `rescheduling` or `terminated` are also free of this charge. A pending answer doesn't always stop the clock, because with async tools the session remains `running` as long as other work goes on. Claude Managed Agents calls this charge session runtime, and AWS bills Amazon Bedrock sessions separately.